Three separate Secrets sit in Kwame's namespace: a key, a certificate authority (CA), and a TLS pair. He keeps them apart so that he can replace one without reading the others, but he would like the CA and TLS files to appear in a single folder.

The example Deployment for the Claude Code self-hosted Agent Proxy, the proxy that runners register through, does this with a projected volume. It mounts `agent-proxy-key` read-only at `/etc/agent-proxy-key`. It combines `agent-proxy-ca` and `agent-proxy-tls` into one volume, read-only at `/etc/agent-proxy-tls`. Both volumes use `defaultMode: 0440`.

```yaml
# in the container
volumeMounts:
  - name: key
    mountPath: /etc/agent-proxy-key
    readOnly: true
  - name: tls
    mountPath: /etc/agent-proxy-tls
    readOnly: true
# in the pod spec
volumes:
  - name: key
    secret:
      secretName: agent-proxy-key
      defaultMode: 0440
  - name: tls
    projected:
      defaultMode: 0440
      sources:
        - secret:
            name: agent-proxy-ca
        - secret:
            name: agent-proxy-tls
```

Kwame keeps the key away from `/etc/agent-proxy/agent-proxy-key`, because the proxy's `doctor` check refuses a Secret volume's linked files there.